# Acceptance tests for the proxy in front of `cma-server`

A self-hosted Claude Managed Agents server on Kubernetes speaks plain HTTP on port 8400, and application requests carry the server API key. A load balancer or ingress that terminates TLS therefore belongs in front of the `cma-server` Service before any client outside the cluster connects. Sign off on that proxy only when every row passes.

| # | Property | Passing condition |
| --- | --- | --- |
| 1 | Request fidelity | Paths and headers arrive unchanged |
| 2 | Body size | Bodies up to 32 MiB are accepted; upload limits are higher if you use the Files API |
| 3 | Buffering | Responses pass through unbuffered |
| 4 | Default read timeout | 2 minutes |
| 5 | Git read timeout | 10 minutes on paths matching `^/cma-[a-z]+/git/` |
| 6 | Retries | A `POST` that a server already accepted is never resent |
| 7 | Caching | No response is ever cached |
| 8 | Routing | Only ready servers get traffic |

**Test 8 depends on the topology.** A proxy that sends traffic to the `cma-server` Service passes already, because the Service routes only to ready servers. A load balancer that reaches the pods directly has to probe `/cma-server/readyz` on each pod and skip any pod that answers `503`.

**End-to-end check.** From a machine outside the cluster, call the health path through the proxy:

```bash
curl -s https://<host>/cma-server/healthz
```

The expected response is `{"status":"ok"}`. That call checks the TLS front end from outside, while `/cma-server/readyz` is the per-pod readiness probe.